A developer at a game studio writes an internal runbook that matches error text word for word. A colleague reports a refused save on the Security posture page in claude.ai, and the text mentions an "accepted risk" and a "reason," which match no entry.

Exact matching is unreliable here, because the page's comment-related refusal messages can differ in wording or in language. They are told apart by what they say and by when they appear:

* The message about a comment that the page no longer shows for the organization appears only after clicking **Attest**.
* The message about a comment that couldn't be loaded appears on the attestation and in the dialog box, where **Attest** cannot be clicked.

For an accepted risk on an automatic control or an information-only control, both messages say "accepted risk" in place of "attestation" and "reason" in place of "comment."